**Q: After upgrading the TypeScript Agent SDK to 0.3.142, `unstable_v2_resumeSession` is gone. Did they drop the ability to continue a saved conversation?**

Resuming is still supported. What 0.3.142 removed is the experimental V2 session API, and that function was part of it. The supported route is the `query()` API, also called V1, where you put the saved session's ID in `options.resume`:

```typescript
import { query } from "@anthropic-ai/claude-agent-sdk";

const resumedQuery = query({
  prompt: "What number did I ask you to remember?",
  options: {
    model: "claude-opus-4-7",
    resume: sessionId
  }
});

for await (const msg of resumedQuery) {
  // handle each message
}
```

Here `sessionId` is the value you saved from `msg.session_id` during the earlier `query()` call. The new prompt goes in the same call as the ID, so no separate `send()` step is involved.